A header hook, declared under `hooks` in the frontmatter of a skill or sub-agent file, gains a wider scope when it is moved out. In its plugin's `hooks` directory or a settings file on the host, it runs in every session that loads it, not only after the skill or sub-agent starts. The move keeps an approval working in **Auto mode** with Claude Desktop 19.9903.1 or later, where header hooks don't approve tool calls. Check what the hook approves before moving it.